**Q: Linear quickstart: how does the reply find its way back to the right place if the bridge holds no state?**

Session metadata carries the routing information. Managed Agents: Linear, from Anthropic's claude-quickstarts repository, is a stateless webhook bridge on Linear's Agent Platform, and it works in two halves. On the way in, an `AgentSessionEvent` creates a Claude Managed Agents session, and the Linear session ID and organization ID are stored in that session's metadata. On the way out, the `session.status_idled` webhook reads the metadata back and uses it to post the agent's reply as a comment in Linear.